**A dependency bump to undici 8 broke my proxied Claude requests on Node 24**

*Nothing in my TypeScript code changed. The only difference is the `undici` version. What happened?*

The Anthropic TypeScript SDK sends requests with the built-in `fetch`, and on Node.js 22 and 24 that `fetch` doesn't work with the `ProxyAgent` from `undici` 8. Return to version 7:

```bash
npm install undici@7
```

Then build the agent with your proxy's address and give it to the client as the `dispatcher` entry of `fetchOptions`, the object that carries runtime-specific fetch settings:

```typescript
import * as undici from "undici";

const proxyAgent = new undici.ProxyAgent("http://localhost:8888");
const client = new Anthropic({
  fetchOptions: { dispatcher: proxyAgent }
});
```

If your code already looks like this, the `undici` version is the part to change.